**In the C# SDK, where do the schema and the actual logic of a Claude tool go?**

Both live on a `BetaRunnableTool`, the type that defines each tool for the beta tool runner in the Anthropic C# SDK. Its `Definition` holds the JSON schema for the input, and its `Run` delegate holds the code that runs when Claude calls the tool.

```csharp
var getWeatherTool = new BetaRunnableTool
{
    Name = "get_weather",
    Definition = new BetaTool
    {
        Name = "get_weather",
        Description = "Get the current weather in a given location.",
        InputSchema = new InputSchema
        {
            Properties = new Dictionary<string, JsonElement>
            {
                ["location"] = JsonSerializer.SerializeToElement(new { type = "string" }),
            },
            Required = ["location"],
        },
    },
    Run = (toolUse, _) =>
    {
        var location = toolUse.Input["location"].GetString();
        return Task.FromResult<BetaToolResultBlockParamContent>(
            $"Weather in {location}: 20°C, sunny"
        );
    },
};
```

Inside `Run`, the arguments are read from `toolUse.Input`.